Mei designs the lobby flow for a cooperative puzzle game in Unity, where each match has a Zoom video session. She asks her team who decides what a session is called, and whether someone has to look that label up in a Zoom account beforehand.

The Zoom Plugin's Video SDK Unity reference, part of a partner-built Claude plugin in anthropics/knowledge-work-plugins on GitHub, assigns that job to the application. The variable is `VIDEO_SDK_SESSION_NAME`, described as the "Session/topic identifier". Its requirement column says "Runtime", and its origin is "Generated by game/app workflow".

This sets it apart from `ZOOM_VIDEO_SDK_KEY` and `ZOOM_VIDEO_SDK_SECRET`, which are found under App Credentials in Zoom Marketplace. For Mei, the game's own workflow produces the identifier while the game is running and supplies it as `VIDEO_SDK_SESSION_NAME`, so her lobby flow needs a step that generates it.